Sharing Claude artifacts across a whole organization and emailing artifact invitations to outsiders are separate organization settings, and the Compliance API activity feed logs them separately, each with boolean before and after values. A change to email invitations for people outside the organization arrives in the `updates` array of a `ClaudeOrganizationSettingsUpdated` activity as `artifact_outside_organization_invites_enabled`. A change to organization-wide sharing arrives as `artifact_organization_wide_sharing_enabled`.

```json
{
  "type": "artifact_outside_organization_invites_enabled",
  "previous_value": true,
  "current_value": false
}
```